An account executive receives fifty inbound sign-ups and suspects several come from customers a colleague already manages. He doesn't want to treat an existing account as a stranger.

List Mode in the Common Room plugin's prospect skill handles this in its second step, where Claude splits known records from new ones. Each row is checked with the `commonroom_list_objects` tool: contacts are looked up by email, and organizations by domain. A row that matches a record already in the Common Room workspace counts as known and keeps its scores, owner, segments and signals. The account executive can therefore see who owns each existing account. The rows that don't match move on to the next step, a lookup in Common Room's Prospector.